Picture a key arriving in the Compliance API's verifier key set for your Access Transparency log (beta), using an algorithm your code supports. It still gets discarded if the SHA-256 of its base64-decoded `public_key`, computed on your side, is absent from Anthropic's list. A key on the list whose algorithm you do not support is dropped as well. The same list provides the dates for each key you keep and settles which keys must sign. It is the Published key fingerprints table.